**AI Fluency Index: method**

The AI Fluency Index, published by Anthropic in February 2026, rests on 9,830 anonymized Claude.ai conversations from a 7-day window in January 2026. Each included several back-and-forths with Claude. Anthropic studied them with its privacy-preserving analysis tool and recorded whether each of 11 observable fluency behaviors was present or absent, and a single conversation could show several behaviors. As a reliability check, Anthropic compared results across each day of the week and across the languages in the sample, and found them consistent.